**Preparing a Windows machine to host Claude Code over SSH**

To run Claude Code on a Windows remote machine from Claude Desktop, plan for two things. Commands will run without a sandbox, since Claude Code runs on native Windows there. The SSH server also has to start a suitable shell, and three are possible: Git Bash, Windows PowerShell 5.1, or `cmd.exe`. For the server itself, Desktop's SSH sessions call for Microsoft's OpenSSH Server.